Claude is offered in three model families: Claude Opus, Claude Sonnet and Claude Haiku. Each family is optimized for a different priority, and the key difference between them is how they balance intelligence, speed and cost. Opus puts intelligence first, Haiku is tuned for speed and cost efficiency, and Sonnet offers a balanced combination of all three qualities. Choosing a Claude model means deciding which of these trade-offs suits the work.